Building trust with users in healthcare, customer service, and consumer applications is the purpose that Anthropic's customer case study assigns to one company's voice technology. That company is Hume AI. Its customers reach their users through natural, empathetic voice conversations, and Hume relies on Anthropic's Claude to power those conversations, the case study reports.